A tool that an MCP server adds next month falls under the toolset-wide policy that you set today in Claude Managed Agents (beta). The reason is that `default_config.permission_policy` on an `mcp_toolset` entry covers the server's tools, later additions included. If that policy runs calls without a check, new tools get the same treatment. For this reason, the no-check permission policy belongs only on an MCP server that you trust. That policy is `always_allow`.